**When do incognito chats get deleted in Claude Desktop on 3P? Does disabling the feature leave old ones lying around?**

An incognito chat on the user's computer is deleted when Claude quits or restarts. After a crash, deletion happens when that user starts Claude again. There is also a time limit: the chat is deleted after 30 unused days, or after the period in `chatSessionRetentionDays` if that key is set.

Turning off `incognitoChatsEnabled`, the managed-configuration key that allows these chats, stops users from starting new ones. Incognito chats that already exist are still deleted, so disabling the feature doesn't preserve them.